A marketing coordinator who works in the Claude desktop app has been asked to mock up a campaign page. A teammate told her that Anthropic's design feature can be opened from the app, and she isn't sure where to look.

She should check the sidebar. With the beta update that Anthropic announced on June 17, 2026, Claude Design got a new home in the sidebar of the Claude desktop app.

Her plan affects whether the feature is switched on. As of that date, Claude Design was in beta on paid plans. It was on by default on Pro, Max, Ultra and Team, and off by default on Enterprise until an admin turns it on. If her company is on Enterprise and the feature is still off, her next step is to ask an admin to enable it.